`disableAutoMode` is the Claude Code setting that, when set to `"disable"`, stops certain cloud sessions from starting in auto mode. Claude Code 2.1.332 (November 25, 2026) changed terminal and VS Code sessions that were moved to Sonnet 5 or Sonnet 5.5 on Bedrock Mantle, Google Cloud's Agent Platform and Microsoft Foundry so that they start in auto mode. This applied only if no mode was set.